**@-mentions and symlinks in Claude Code**

An @-mention attaches a file to a Claude Code prompt. Claude Code 2.1.354, released December 21, 2026, changed @-mentions so that they left out some symlinks (links that point to another file) whose target lay outside the project. The change came with a way to attach such a file anyway: add a `Read` allow rule to your permissions. That rule has to name the file that the symlink leads to.